An essay-feedback prompt may contain grading directions, course background, sample comments and a student essay that changes with every request. Run together, those parts make for a complex prompt that is easier to misread. Current Claude models (including Claude 4.6 and later models and Claude Haiku 4.5) are helped by a wrapper around each type of content: directions in `<instructions>`, background in `<context>`, the essay in `<input>`. Structuring a prompt with XML tags in this way lowers the chance of misinterpretation.